# Worked example: a session that never leaves the queue

An operator runs two runners in a Claude Code self-hosted environment (public beta, Team and Enterprise plans). Both are online, yet a developer's new session stays queued.

**Gathering state.** On one runner host the operator signs in and starts the guided diagnosis:

```bash
claude auth login
claude self-hosted-runner doctor
```

The doctor subcommand opens an interactive Claude Code session with the runner's logs and state attached. Signing in first lets it query the environment, its runners and its queued sessions. On a host without that sign-in, such as one authenticating with an API key, it would see only the local health endpoint, metrics and the runner's log, and the log only if `--log-file` had been passed.

**Finding the holders.** A likely cause is that each online runner is locked to some other owner. The operator checks the `claude_code_self_hosted_runner_locked_account` metric and the `locked_account` field in the `[runner:health]` log line. The first runner shows a colleague's email. The second emits no `locked_account` series and logs `locked_account=yes`. That runner is locked too, but an email is shown only after a runner is issued a session token with an `act.email` claim. A Claude Tag agent's sessions never carry that claim.

**Resolving it.** With both runners held, the choices are to add replicas or to wait until an existing runner drains and restarts. The operator adds a replica. Had the environment used on-demand runners, the place to look would have been the orchestrator instead.

**If the checks had not explained it,** the route for reporting a self-hosted environment issue is the organization's Anthropic account team.